Consolidating Claude storage into one AWS account works as long as certain pieces stay separate. Every Anthropic organization in the account must have a dedicated bucket, paired with a KMS key that belongs to it. Every bucket, in turn, must be set up from a separate CloudFormation stack or a separate Terraform folder. Under those conditions, multiple organizations and multiple buckets fit in a single account for customer-owned storage in Enterprise Frontier Safeguards (EFS, in beta).